A technical writer is cataloging everything a blockchain data integration exposes to Claude. He has already sorted the entries for docs, queries, dashboards and schedules, and five names are left over without a heading.

In the tool list of the Allium connector for Claude, those five fall into three small groups. Catalog metrics have two tools, skills have two, and one tool stands alone:

```
get_catalog_metric
list_catalog_metrics

get_skill
list_skills

list_compute_profiles
```

The first two groups share a pattern. Each has a `list_` tool with a plural name and a `get_` tool with a singular name. Compute profiles appear only in `list_compute_profiles`, with no matching `get_` tool listed on Allium's marketplace page. The writer can finish his catalog with three headings: catalog metrics, skills, and compute profiles.